**Logging how many tokens Claude produced and which ceiling it hit**

A log line for a very long generation from `claude-opus-5-6` needs a number and a cause. The number is `response.usage.output_tokens`. For the cause, a full context window shows as `model_context_window_exceeded`, exactly the requested 20000 tokens shows as `max_tokens`, and anything else counts as natural completion, all read from `response.stop_reason`. This Anthropic Python SDK sample is not for requests that enable the Resumable Messages beta.

```python
response = client.beta.messages.create(
    model="claude-opus-5-6",
    messages=[{"role": "user", "content": prompt}],
    max_tokens=20000,
)

match response.stop_reason:
    case "model_context_window_exceeded":
        cause = "context limit reached"
    case "max_tokens":
        cause = "max_tokens reached"
    case _:
        cause = "natural completion"

print(response.usage.output_tokens, cause)
```